A plant's morning report in Claude for Manufacturing answers several questions at once: how output compared with plan, what overall equipment effectiveness (OEE) was along with each of its three components, which downtime ranked highest by minutes and which by frequency, what the losses cost in dollars, and which exceptions need deciding today. Those figures rest on a join of the previous night's planning, production and maintenance exports, where keys that do not match are flagged by class. The skill that does the join and the computation is `morning-plant-pulse`.